**Decision guide: choosing among Anthropic's security offerings**

Anthropic's cybersecurity solutions page presents several routes for defenders, and the right one depends on the job.

**Is the goal to find and fix vulnerabilities in existing code?** Claude Security is the product for this. Anthropic says it reasons about code like a security researcher: it scans for vulnerabilities, validates the findings and proposes targeted patches.

**Is the goal to stop problems before they ship?** The Code Review skill fits a CI/CD workflow, the automated pipeline that builds and delivers code. It sets up automated pull request reviews meant to catch logic errors, security vulnerabilities and regressions across the full codebase.

**Is the goal to build something custom?** The Claude Developer Platform lets teams ship their own defender tools and security agents via the Agent SDK, MCP and the Claude API. Sandboxed execution, credential isolation and audit logging are built in.

**Is the goal to use Claude Mythos 5?** Initial access is limited to a small number of partners in Project Glasswing, organizations that maintain critical infrastructure or software the world depends on, where a successful attack would be catastrophic. Anthropic said it was working toward steadily expanding access to Claude Mythos 5 through a trusted access program.

**Is the need a Mythos-class model for general use?** Anthropic names Claude Fable 5 for that role, describing it as safe for general use through additional safeguards.

Teams outside Project Glasswing still have options. Anthropic states that Claude Security, its open-source reference tools and the practices coming out of Glasswing are available to all security teams.